# Auditing `.claude/settings.json` for Claude Code cloud sessions

A repository's `.claude/settings.json` is part of the clone that a Claude Code cloud session starts from, but the session honors only some of it. Go through the file against this table before relying on it.

| Entry | Applies in the cloud session? | Reason |
| :- | :- | :- |
| Hooks | Yes, with conditions | Part of the clone |
| `deny` and `ask` permission rules | Yes, with conditions | Part of the clone |
| `allow` rules | No, in an Anthropic-hosted environment | Needs workspace trust |
| `additionalDirectories` | No, in an Anthropic-hosted environment | Needs workspace trust |
| `extraKnownMarketplaces` | No, in an Anthropic-hosted environment | The session doesn't add the listed marketplaces |
| Proxy and TLS variables in `env` | No, in an Anthropic-hosted environment | The hosting environment manages the API connection |

**The conditions.** Hooks and the `deny` and `ask` rules take effect if the session started with one repository and no other was added afterward. They don't apply in Claude Tag sessions, or in the sessions that load less configuration, which are cloud threads in a project, PR Steward sessions and Approvals classifier runs.

**Workspace trust.** An Anthropic-hosted session starts without it, which is why `allow` rules and `additionalDirectories` are unavailable even though they sit in the same file as the rules that work.

**Ignored `env` keys.** Examples are `NODE_EXTRA_CA_CERTS` and the mTLS client certificate variables. Claude Code ignores these keys in an Anthropic-hosted environment because the hosting environment is responsible for the session's API connection.